The idle reason `retries_exhausted` can appear while scripts are still open in a Claude Managed Agents (beta) session with async tools. It happens when an `exhausted` error from outside a model request (a `session.error` event whose `retry_status` type is `exhausted`) comes as a thread starts to run again. Two restarts produce this result: one that follows your answer to the last call waiting on you, and one in which the server resumes its work on a `running` thread.